"Async tools" names two different features on Claude Platform. In the Messages API, your code tells the model that a tool call is still running and sends its result later. In Claude Managed Agents, the server handles that step, and each call gets at most one result. The shared name doesn't make the two features the same.